**Which answers first, a hook or a mod**

When both a hook and an installed mod weigh in on the same Claude Code tool call, the hook goes first. Claude Code runs the `PreToolUse` hooks, which are shell commands you register to deny, prompt for, or approve a call, and only then does the mod respond. The event a mod handles to give that later answer is named `tool.check`.